# Decision guide: acting while Claude Code is busy

Claude Code 2.1.287 (October 1, 2026) changed what happens to work in progress when a person steps in. The cases below describe behavior as that release set it.

| Situation | Action | Result in 2.1.287 |
|---|---|---|
| A command or sub-agent is running in VS Code and you want to carry on | Choose "Run in background" | It moved to the background |
| You want the output of a background shell or Monitor in VS Code | Open the agent map | The output appeared on its card |
| You are answering a session from `claude agents` | Send the reply | It arrived as a queued message |
| You want a slash command while a turn is running | Send it from `claude agents` | It ran when the turn ended, unless it was `/stop` |
| An SDK session is in the middle of a web fetch or web search | Send a message with priority "now" | The fetch or search was not canceled and kept loading in the background |

Two points affect the choice. First, `/stop` was the only slash command excluded from the end-of-turn wait. Second, the SDK improvement named web fetches and web searches specifically.

When several permission prompts (requests for approval before Claude acts) are waiting, the order matters too. The release showed them oldest first, so the prompt you were reading was not covered by a newer one. A prompt with a countdown still opened on top.